**Build times in CodeWords with Claude: what are the before and after numbers?**

Anthropic's case study of CodeWords, the workflow automation platform from Agemo, gives two pairs of figures. Simple automations that took 11 minutes to build dropped to 115 seconds. Complex automations went from 25 minutes to 6 minutes. For the complex case the study offered a reason: the decrease came largely because fewer iterations were needed to fix issues, so users spent fewer rounds correcting problems in what had been generated. An example of the complex kind is an automation that draws on multiple data sources at once.